**Worked Example: When Does Extra Detail Cost a RAG Answer Its Score?**

The Claude Cookbook's Retrieval Augmented Generation guide (July 2, 2024) recorded a run in which Claude 3.5 Sonnet graded answers from Claude 3 Haiku against reference answers drawn from Claude 3-era documentation. An answer passes when it matches the reference in substance, with no contradiction and no critical omission. Three verdicts show where the boundary fell.

**Case 1: different wording.** The question concerned image limits. At that time the Claude API allowed up to 20 images per request, and the claude.ai interface was limited to 5 images per turn. The two answers differed on "per turn" versus "per request", but the numbers were identical. The verdict was true.

**Case 2: a compatible addition.** The question asked for the order of events in a Claude API stream. The generated answer listed the same sequence as the reference and added that `message_start` contains a Message object with empty content. That detail contradicted nothing, and the verdict was true.

**Case 3: unverified additions.** This question was about the `content` parameter. The reference said that Claude's response could be pre-filled, meaning that its beginning was supplied by the caller, through `content` in a message with the assistant role. The generated answer included that point. It also made claims about system prompts, simulating conversations and `max_tokens` that the reference did not mention and that might not have been accurate. The judge chose to be strict about documentation accuracy and returned false.

Cases 2 and 3 both added material. The addition in Case 2 was consistent with the reference, whereas the additions in Case 3 were treated as potential misinformation.